**Q: For a codebase audit in Claude Managed Agents, what multi-agent approach should I default to, and how do I keep the bill bounded?**

Use a dynamic workflow, in which the agent writes a program that runs many agents in the background and combines their results. It suits most work that needs more than one agent: jobs with many pieces, parallel jobs, or long tasks that should finish sooner. Audits, migrations, deep research and cross-checking are typical examples.

Each agent in a run consumes tokens, so set a session budget. It caps the session's spend, workflow runs included. The amount is in cents, so "500" means $5.

Claude Managed Agents is in beta, and the `multiagent_20261001` type that enables workflows by default is unavailable on Amazon Bedrock.